# Site policy in the built-in browser of Claude Desktop on 3P

Claude Desktop on 3P, the desktop app deployed against a third-party inference provider, has a built-in browser in which users and Claude can both open web pages. Three managed-configuration keys, all available since version 2.2553.0, decide which sites Claude may use there. None of them limits the person at the keyboard, who can still view any site.

The starting rule is `builtinBrowserDefaultDomainPolicy`, an enum with two values. `allow` is the default and also applies when the key is unset. `block` means Claude does not open sites by default.

Exceptions to `block` go in `builtinBrowserAllowedDomains`, a string array of the sites Claude may open, read, and act on. Under `block`, these allowed sites open even when `allowedEgressHosts` leaves them out.

The third key, `builtinBrowserBlockedDomains`, is a string array of sites that Claude may not open, read, or act on. It wins over the allowed list: a blocked site remains off limits even if an allowed entry covers it.

Anthropic's site safety list interacts with both arrays. A site that the safety list blocks stays blocked to Claude even when it is in the allowed list. Where the safety list only asks for confirmation, an allowed entry lets Claude work with the site without asking each time. A site in the blocked list is refused before the safety check runs, so Anthropic never receives its address.

In an Admin Console organization, these three keys are set automatically. The other browser keys `builtinBrowserDataImportEnabled`, `builtinBrowserSignInCodesEnabled`, and `builtinBrowserClientCertificateHosts` are not available in the Admin Console.